**Q: A project doc 404s in the Compliance API. All I really need is who added it and when. Am I out of luck?**

Probably not. First confirm the document's state by listing the project's current attachments:

```text
GET /v1/compliance/apps/projects/{project_id}/attachments
```

A text project document (`claude_proj_doc_...`) that is absent from this list was deleted. For metadata alone, find its `claude_project_document_uploaded` activity record in the Activity Feed. The record shows who uploaded the document, when they uploaded it, and to which project, which covers both of your questions. It does not include the document's name, so you can't recover the title from that record.